A publishing tool lets editors press "continue" on a chapter draft that Claude left unfinished. Some editors do so within minutes, and others return after a weekend. The developer has to decide how long the button can rely on the saved state.

With Resumable Messages, a Claude Messages API beta (header `resumption-2026-10-08`), the saved state is a token, and its lifetime depends on the kind:

| Token | Expires |
|---|---|
| Resumption token | 24 hours after the response that returned it |
| `available_on_other_model` token | After 5 minutes |

The 24-hour clock starts at the response that returned the token, so the tool records that time beside it. A draft left over the weekend can no longer be resumed with its token. An `available_on_other_model` token is too short-lived to wait on an absent editor, so the tool should use it promptly.